**`chunk_text()` and `summarize_long_document()` in Python**

`chunk_text()` slices text into 20,000-character chunks for meta-summarization with the Claude API's Python SDK. `summarize_long_document(text, details_to_extract, model="claude-opus-5-6", max_tokens=16000)` runs the single-document helper `summarize_document()` on every chunk, then merges the results with one last `client.messages.create` call. Prompts are shortened here.

```python
client = anthropic.Anthropic()

def summarize_document(
    text, details_to_extract, model="claude-opus-5-6", max_tokens=16000
):
    details = "\n".join(details_to_extract)
    response = client.messages.create(
        model=model,
        max_tokens=max_tokens,
        messages=[{"role": "user", "content": f"Summarize. Focus on:\n{details}\n\n{text}"}],
    )
    return next(block.text for block in response.content if block.type == "text")

def chunk_text(text, chunk_size=20000):
    return [text[i : i + chunk_size] for i in range(0, len(text), chunk_size)]

def summarize_long_document(
    text, details_to_extract, model="claude-opus-5-6", max_tokens=16000
):
    details = "\n".join(details_to_extract)
    chunk_summaries = [
        summarize_document(
            chunk, details_to_extract, model=model, max_tokens=max_tokens
        )
        for chunk in chunk_text(text)
    ]
    final_summary_prompt = f"""Combine these summaries. Focus on:
{details}
<chunked_summaries>
{"".join(chunk_summaries)}
</chunked_summaries>"""
    response = client.messages.create(
        model=model,
        max_tokens=max_tokens,
        messages=[{"role": "user", "content": final_summary_prompt}],
    )
    return next(block.text for block in response.content if block.type == "text")
```